**Q: I only need the name and size of a file Claude made during a chat. Is there a Compliance API call that doesn't download the whole thing?**

Yes. The Claude Compliance API has an endpoint called "Get Claude-generated file metadata", which describes a file the assistant created via tool use:

```
GET /v1/compliance/apps/chats/generated-files/{claude_gen_file_id}
```

Replace `{claude_gen_file_id}` with the ID of the generated file. The response is metadata only and does not contain the file's bytes. It includes `filename`, the file's display name, and `size_bytes`, its size in bytes, although the size can be null when it isn't available. If you later want the file itself, call the sibling endpoint, which has the same path followed by `/content`.